**Getting a React component that matches the project**

A developer asks Claude Code for a React component and mentions neither the styling library nor the team's conventions. Claude Code nonetheless knows that Tailwind is the styling tool and that conventions such as named exports apply. The knowledge comes from a Markdown file in the project root that lists Tailwind as part of the stack and spells out the code style. That file is CLAUDE.md.